**Text like `ID$1` stays as written in a skill**

Authors of Claude Code skills and commands may find that `ID$1` comes through unchanged. This is intended: version 2.1.347 leaves a `$N` exactly as typed whenever one or two capitals stand directly before it. For those spots, the replacement named in Anthropic's changelog is `$ARGUMENTS[1]`:

```
$ARGUMENTS[1]
```